**Do I need to keep the baseline's outputs around, or can my Claude app eval produce them on demand?**

Keep them if you plan to hillclimb, meaning iterate on the app over several rounds against the same eval. In a pairwise eval, a judge compares each variant's output with a baseline's output, and the win rate only means something relative to that reference. Regenerate the reference and "win rate" silently changes meaning between rounds.

Generate the baseline outputs once and write them to disk, one artifact per case:

```
baseline/ref/<id>.html
```

Every later variant produces fresh output and gets judged against those frozen files. Set this up at the start, before the first round of tuning, and never regenerate the reference afterward.